**Compacting on every turn as a cache-breaker**

Compacting a conversation on every turn undermines prompt caching on the Claude API. Compacting rewrites the message history, and a rewrite invalidates the cache from the edited point forward. Previous messages should be pruned infrequently so that most calls can still reuse the cached prefix. A second cost applies if the model runs a preserved thinking check: in that case, rewriting history also invalidates every later thinking block.